**Migration guide: from summary-only to keeping the last exchange**

Suppose a Python support bot on `claude-opus-5-6` already uses threshold compaction (beta, header `compact-2026-01-12`), which summarizes older context into a `compaction` block at a token threshold. Today it continues from the summary alone: it calls `client.beta.messages.create` with a `compact_20260112` edit and appends all of `response.content`, which carries the block forward. The team now wants the most recent turns preserved verbatim, which is the other supported way to continue.

**Step 1.** Add a pause to the existing edit:

```python
context_management={
    "edits": [
        {
            "type": "compact_20260112",
            "trigger": {"type": "input_tokens", "value": 100000},
            "pause_after_compaction": True,
        }
    ]
}
```

**Step 2.** When a block with a summary comes back, rebuild the list. The block goes first, in its own assistant message, followed by `kept`: the last three messages (the previous exchange plus the current user message), with the assistant turn's `thinking` and `redacted_thinking` blocks removed and that turn omitted if it ends up empty.

```python
messages[:] = [{"role": "assistant", "content": [compaction_block]}] + kept
```

**Step 3.** Send a second request that still includes the edit, and append its response:

```python
response = client.beta.messages.create(
    betas=["compact-2026-01-12"],
    model="claude-opus-5-6",
    max_tokens=16000,
    messages=messages,
    context_management={"edits": [{"type": "compact_20260112"}]},
)
messages.append({"role": "assistant", "content": response.content})
```

**If the bot uses async tools,** whose calls can still be running when compaction happens, step 2 needs two checks at every compaction. Was a call still running at the block? Does a kept message hold a `tool_result` for a call made before the kept messages? A yes to either means the original list must stay: append the response and continue the request.